`system`, `model` and `messages` are the arguments of a basic `messages.count_tokens` call in Anthropic's Python SDK, and they are the same inputs used for creating a Claude message. The system prompt is passed through `system`, separate from the `messages` list. The method returns the estimated input tokens.

```python
response = anthropic.Anthropic().messages.count_tokens(
    model="claude-opus-5-6",
    system="You are a scientist",
    messages=[{"role": "user", "content": "Hello, Claude"}],
)
print(response.json())
```

On `claude-opus-5-6`, the printed JSON is `{ "input_tokens": 14 }`.